**Q: If part of `agentpolicy stop` fails, say because the disk is full, does the whole thing abort?**

No. In the openshell-policy reference from anthropics/claude-quickstarts, the remaining steps of the kill switch still run when one fails, and the command names the failed step and exits non-zero. That holds even for the first step, writing the stop to the ledger. With a full disk the covered OpenShell sandboxes are still halted, but the stop is unrecorded, and the command warns in capitals that the dispatcher, the service that hands sessions their sandboxes and workers, will go on serving those sessions until the stop can be written.